**Q: I heard the next MCP release will let my server verify that a real person is on the other end instead of a bot. True?**

That overstates it. The idea you heard about is human-presence attestation, which would distinguish interactive clients from headless agents. In the Model Context Protocol (MCP) roadmap last updated on 2026-11-16, it is only a topic under discussion. It may come into scope as the Agent Identity Working Group forms, along with other agent identity concerns, but it is not among the listed deliverables. The two deliverables named for "Agent Identity and Enterprise-Ready Security" in this period are Demonstrating Proof of Possession (DPoP) and agent identity and delegation, and even those reflect current thinking rather than firm commitments.